**Q: I'm pretty new to Terraform, and I'm listing our agents with Anthropic's provider. I figured the permission setting on a tool like grep would just be a string saying "allow" or "ask". Is that how it shows up?**

No, it isn't a string. In the `anthropic_beta_agents` data source of the Anthropic Terraform provider (`anthropics/anthropic`, currently a public beta), `permission_policy` is a block that describes the permission policy for tool execution. For the `glob`, `grep` and `read` tool configs in `agent_toolset_20260401`, that block holds three read-only nested attributes: `always_allow`, `always_ask` and `auto`. The schema lists no fields inside any of the three. For `grep`, the paths look like this:

```
items.tools.agent_toolset_20260401.configs.grep.permission_policy.always_allow
items.tools.agent_toolset_20260401.configs.grep.permission_policy.always_ask
items.tools.agent_toolset_20260401.configs.grep.permission_policy.auto
```

The `glob` and `read` configs have the same three attributes under their own `permission_policy`.